A mobile developer is about to edit a login module that she has never touched. She would like to see earlier decisions and known traps around those files first, and afterwards to add a note of her own for whoever comes next.

Her project uses Verity by Codacy, a plugin in the Claude marketplace, and its `memory` component serves both needs. It browses, queries and extends the project knowledge graph, which lives at this path:

```
.verity/memory/
```

The graph is made of typed nodes and edges covering decisions, patterns, security constraints and gotchas. The listing suggests using `memory` to pull prior context on files. The developer can query the graph for what it holds about the login module before she starts, then extend it with what she finds during the work.